`storeconnect-apex-integration` is a skill in StoreConnect Agent Skills, a Claude marketplace plugin for StoreConnect storefronts and point of sale. It deals with customer-owned Apex and other patterns on the Salesforce side of a StoreConnect storefront. Among its topics are deciding whether a given requirement needs Apex at all, and using supported records and automation.